**Google Cloud URL for the work item update?**

*On Claude Models on Google Cloud (Anthropic managed). Need the endpoint and auth for patching work item metadata.*

The beta Update Work Item call goes to `claude.googleapis.com`, with your project and workspace in the URL:

```bash
curl https://claude.googleapis.com/v1/projects/$ANTHROPIC_GOOGLE_CLOUD_PROJECT/locations/global/workspaces/$ANTHROPIC_GOOGLE_CLOUD_WORKSPACE_ID/invoke/v1/environments/$ENVIRONMENT_ID/work/$WORK_ID \
    -H 'Content-Type: application/json' \
    -H 'anthropic-version: 2026-10-21' \
    -H 'anthropic-beta: managed-agents-2026-04-01' \
    -H "Authorization: Bearer $(gcloud auth application-default print-access-token)" \
    -d '{"metadata": {"foo": "string"}}'
```

The location segment is `global`, and the usual path, `/v1/environments/$ENVIRONMENT_ID/work/$WORK_ID`, follows `/invoke`. For authentication, the bearer token is the output of `gcloud auth application-default print-access-token`, because this platform uses Google Cloud credentials instead of a Claude API key. The request body is the same `metadata` patch, merged into the work item's existing metadata.